**Q: Median latency on our Claude API integration is fine, but p99 is ugly. I've tuned prompts for weeks. What should I check on the client side?**

Look at two things. First, check your SDK client's timeout and retry settings against your latency target, and confirm which errors get retried. Settings that allow more waiting than your target permits won't bound the slowest tasks.

Second, keep rate-limit headroom. If your traffic runs close to the limit, requests draw 429 errors, and the retries after them can become the latency tail.

Levers that shorten the typical task and its 90th percentile don't bound the slowest tasks at p99. Find out why your slow tasks are slow first, because that decides which fix applies.